Input tokens cost less on the Claude API when a request carries only the material its task requires and anything further is left for the model to retrieve. A large table, for example, can be mounted through the Files API and processed with code execution, so that just the answer enters context. The name for this approach to cutting input spend is progressive disclosure.